**Campfire plugin for Claude: how many tools, and what are they called?**

The Campfire listing in the Claude marketplace, which connects Claude to data in a Campfire ERP (enterprise resource planning system), names 12 tools. Nine of them begin with `get_`: `get_accounts`, `get_aging`, `get_budgets`, `get_contracts`, `get_departments`, `get_entities`, `get_tags`, `get_transactions`, and `get_vendors`. The remaining three have no such prefix and take their names from financial statements: `balance_sheet`, `cash_flow_statement`, and `income_statement`. Together these make up the tool list shown for an integration whose tagline is "Search, analyze, and export Campfire data".